**`MEMORY.md` in auto memory**

`MEMORY.md`, the file used by Claude Code's auto memory, changed status in version 2.1.348 on December 15, 2026. From that release it was no longer presented to Claude as a set of instructions that had to be followed exactly. The guidance that came with the change was to move strict rules out of reliance on `MEMORY.md` and put them in `CLAUDE.md`.